Should a team bring in Terraform just to manage its Claude Managed Agents resources? If the project has no Terraform today, the recommendation points elsewhere. An official Anthropic Terraform provider exists in beta, but a project without existing Terraform usage is better served by the Anthropic CLI, specifically by the command `ant apply`.